A spreadsheet of claude.ai project IDs might include a row from a different organization by mistake. When a tagging script reaches that row, it can't view the project's cost-reporting labels or overwrite them, and the request comes back as `404`. Other organizations' projects are one of several kinds that get this error, alongside deleted projects, so the status code alone doesn't reveal the cause. The script is calling the project tag endpoints of the Admin API, which are in beta for eligible Claude Enterprise organizations.